**An "allow internal traffic" rule can expose more than intended**

When every machine on your network can connect to a proxy that you set up for Claude Code runners, look for a network rule that permits internal traffic in general. Such a rule can leave the self-hosted Agent Proxy's listener open network-wide. Narrow its allowed sources until they match the real source range of the runners, and include this check whenever you review an Agent Proxy setup.